After switching a project to Resumable Messages, a developer may notice that Claude refusals no longer hand back a fallback credit token. That is the defined behavior. Any refused Messages API request that turned on `resumption` returns `null` for `fallback_credit_token` and also `null` for `fallback_has_prefill_claim`. Those two fields belong to fallback credit, the beta for retrying a refused request on another model at lower cost. The savings remain available, since retrying on another model with the resumption token yields the same credit.